**Halfway through a no-gap change on our Claude Enterprise MCP tunnel, with both Docker Compose projects up. Which one answers when a colleague makes a tool call?**

It depends on how far you got. The no-gap method starts a second Compose project next to the first: its proxy, then its tunnel client. From the moment the new tunnel client connects, either project can take a member's call.

So your edited configuration can serve real calls before you stop the first project, and your own test calls can land on either side. That explains the test step's wording: keep making tool calls from Claude until the new project's `mcp-proxy` log shows `request completed` with status `200` or `202`, and continue only if no call fails.